**Q: What did CRED say it wanted to do next with Claude Code?**

CRED's stated next goal was agentic execution, a division of labor in which the coding tool does most of the building and developers mostly review. The team at the Indian fintech company put it this way in Anthropic's customer story: "Next, our goal is to move toward agentic execution, where developers primarily focus on reviewing pull requests while Claude Code takes on the bulk of coding and testing." Claude Code is Anthropic's command line tool for delegating coding tasks from the terminal. CRED described this arrangement as a goal it was moving toward, not as something it had already achieved.